Preparing a briefing on a rival's troubled product, a consultant needs to pull together its American approval history, its label, any letters the regulator sent, inspection findings and recalls. He would rather not visit a dozen separate sites.

Rhizome AI, a plugin in the Claude Marketplace, lists broad FDA coverage among its datasets. For drug, biologic and device approvals it names Drugs@FDA, the Purple Book, the Orange Book, 510(k)/De Novo and PMA. The FDA datasets also include DailyMed labels, guidance (product-specific guidance included), advisory committees, CRLs, warning and untitled letters, 483s and inspections, recalls, orphan designations, clinical trials, the CFR and the Federal Register. Approvals, labels, letters, inspections and recalls, everything in his briefing, all appear on that list. FDA adverse event databases are a separate matter: the listing places FAERS and MAUDE among the additional databases for Enterprise accounts.